Suppose a new session in the Claude Desktop Code tab opens with its prompt box mid-window and you want Claude to run over SSH or in a WSL distribution. Those targets are under Other machines in the second control below the prompt box, the Runs on menu, which also holds the Local and Cloud choices. Picking what Claude works on uses the first control, the folder menu: a recent folder, Open a folder, a cloud session's repository under Repositories, or a saved environment under Environments.